Halfway through a setup checklist, Idris, a systems administrator at a university research lab, reaches the final step and wonders whether to click it now or wait for the rollout next week. His lab's in-app cloud sign-in uses the `broker` flow, and he has decided to let terminal users sign in through a browser.

Timing matters when an admin allows browser sign-in in place of the broker for Claude Code (2.1.345 and later for in-app Workforce Identity or Entra ID sign-in) in the Enterprise Admin Console. Idris should complete the earlier steps now but leave the last one, **Turn on both switches**, until he turns on sign-in from Claude Code.

Had sign-in from Claude Code already been on, the order would differ: he would tell developers first and take the **Turn on both switches** step afterward.